A volunteer coordinator at a food bank, Anneliese, wants her sign-up form to bring people into a Zoom Team Chat channel, show who is in it and clear out a whole crew after an event.

The partner-built Zoom plugin for Claude in anthropics/knowledge-work-plugins has a granular OAuth scopes reference listing the permission string for each Zoom endpoint. In its Chat Channels table, listing members uses `team_chat:read:list_members` and inviting members uses `team_chat:write:members`. Removing a member and leaving a channel share `team_chat:delete:member`, while removing many at once ("Batch remove members from a channel") uses `team_chat:delete:batch_members`. Each of these has an `:admin` variant.

Joining is the exception. "Join a channel" lists only `team_chat:write:member`, in the singular and with no admin variant. Her developer has to keep the plural invite scope and the singular join scope apart, since they differ by one letter.